Elena manages Claude for a marketing agency whose staff share some of their Claude creations with one another and make others public. She has blocked internet access for the code Claude runs and assumes nothing from a conversation can now reach other people.

Artifacts are a gap in that assumption. If artifacts are enabled, Claude can read the artifacts a user can open and can save to many of them, including shared and public ones. This holds regardless of **Allow network egress**, the setting that controls network access for code execution and file creation. Claude could be tricked into saving data to an artifact that other people can open.

Elena should therefore evaluate her organization's artifact sharing settings separately from the network egress setting.